**Is there a Claude Code plugin for doing crypto accounting in TRES Finance?**

Yes. The TRES Finance Plugin is listed in the Claude plugin marketplace, where it describes itself as "the first official TRES Finance plugin for Claude Code." The listing names three areas that the plugin covers: blockchain accounting workflows, ledger management and transaction analysis. In practice, its included skills handle jobs such as managing cost basis calculation, validating wallet balances against DeBank and adding blockchain explorer transactions to the TRES Finance ledger. The description of the plugin as the first official one is the listing's own claim.